# Status report versus closing certification in the closing-checklist skill

The closing-checklist skill of Anthropic's claude-for-legal corporate-legal plugin can be asked for two outputs that sound alike but are handled differently: a "what's blocking" report and a certification that the deal is ready to close.

| | Status report (Mode 4) | Certification or closing memo |
|---|---|---|
| What it says | Where each checklist item stands | "Ready to close / all CPs satisfied," meaning every condition precedent is met |
| Gate | Not required | Consequential-action gate applies |
| Role check | None under the gate | Claude reads `## Who's using this` in `~/.claude/plugins/config/claude-for-legal/corporate-legal/CLAUDE.md` |
| For a Non-lawyer | No gate question is asked | Claude asks about attorney review and withholds the final version absent an explicit yes |

The report is descriptive. Headed "Closing Checklist Status", it states the target close date and days remaining, then counts items as total, done, in progress and not started. Its four groupings are 🔴 Blocking and at risk, 🟡 Blocking, on track, ✅ Complete, and Not blocking (post-closing, informational).

A certification carries more weight. According to the skill, declaring the closing conditions satisfied has legal consequences, since funds flow and post-closing obligations are driven by that signal. A closing memo that makes the same assertion is treated the same way.

Both outputs sit inside limits that the skill states for itself. It tracks that consents, filings and documents are needed, but it does not obtain, file or draft them. The purchase agreement determines what is blocking, and the skill only reads that agreement. In its own words, "It doesn't close the deal. It tells you when you can."